**I heard self-hosted Claude Managed Agents rejects a gateway token that has no expiry. True?**

No, the token gets used. With the `oauth_exchange` credential supplier, the server looks for `expires_in` in the OAuth token endpoint's reply and for an `exp` claim in the token. When both are absent, it sends the token to the model gateway but doesn't store it.

The cost is repetition: with nothing stored, the server asks for another token on every model call. This behavior applies only when the two are missing together, so if you see a token request per call, check whether your endpoint returns `expires_in` and whether the token carries `exp`.